**Q: I wrote `Bash(*)` in my Claude Code permission rules. My understanding is that it means the same as plain `Bash`. Have I got that right?**

You have, as of Claude Code 2.1.20. That release changed permission rules like `Bash(*)` to be accepted and treated as equivalent to `Bash`.

Version 2.1.20 made two other changes to permissions and configuration. Background agents were changed to prompt for tool permissions before launching, so the permission request comes ahead of the agent's start. Config backups became timestamped and rotated, with the 5 most recent kept, a change made to prevent data loss.